**`sso_restricted_to_scim_directory_members`**

This boolean appears on every `identity_providers` entry in the Compliance API's effective organization settings response, GET `/v1/compliance/organizations/{organization_id}/settings`. It reports whether sign-in with that identity provider (IdP) connection is limited to the people whom the connection's SCIM directory lists as active. Two groups are exempt from the limit: primary owners and parent organization owners. The surrounding `identity_providers` setting describes the parent organization and goes only to API keys that are not restricted to a single organization.